**Reusing a production request body for cache warming**

Copying a live Claude Messages API payload and changing only the token limit to zero can fail. If the payload streams its response (`stream: true`), turns on extended thinking (`thinking.type: "enabled"`), asks for structured outputs (`output_config.format`), or forces tool use with a `tool_choice` of `{"type": "any"}` or `{"type": "tool", ...}`, it presumes generated tokens that the request has no budget for. The API rejects such a combination with an `invalid_request_error`. These are the request-level limitations of `max_tokens: 0` cache pre-warming.